The Claude Android widget counts toward a user's usage limit: all interactions started through it are included. That covers a conversation opened with the chat button, a chat begun with the camera button, and a chat begun with the microphone button for voice dictation. The widget is a home screen feature available on Android 8.0 Oreo and above.